**Q: If my scheduled reviewer exits 0, I assume it remembered last night's review. Is the exit code enough?**

It isn't. The Claude Cookbook's `scheduled_review.py` (Python Claude Agent SDK) reports continuity in a `RESUME-LINK` line on every resumed run. `same_session=True` with a steady `recalled_findings` count, the number of earlier finding ids that came back, means continuity is working.

Two problems still exit 0:

- An outright break prints `RESUME-LINK-BROKEN` at the start of a line. It fires when the session was lost, the echo of the prior review was lost, or recall hit zero. Alert on it; the run has already saved a new baseline for the next cycle.
- A gradually collapsing `recalled_findings` count prints no marker. Set a threshold in your own alerting, and treat the drop as the signal to reset the session.